Wanting a regional or multi-region endpoint narrows the choice between the two Claude offerings on Google Cloud. The location for Claude Models on Google Cloud (Anthropic managed) is `global`, so those endpoint types are found on Claude Models on Google Cloud (Google managed), which offers a global endpoint as well. You can recognize that offering by its Agent Platform hosts: `{region}-aiplatform.googleapis.com`, `aiplatform.eu.rep.googleapis.com`, `aiplatform.us.rep.googleapis.com` and `aiplatform.googleapis.com`.